**Top-level fields of a Get Cost By Dimension response**

Get Cost By Dimension (`GET /v1/organizations/analytics/cost`), a beta Claude API endpoint, answers a successful request with status 200 and a JSON object of four top-level fields:

- `data`: an array of cost rows.
- `data_refreshed_at`: the RFC 3339 timestamp of the export the response was served from, or null when no export yet covers any part of the requested range.
- `has_more`: a boolean that tells whether another page is available.
- `next_page`: the cursor for that page, or null when `has_more` is false.